A developer writing a log-analysis command-line tool in Rust calls Claude Opus 4.6 on Amazon Bedrock and receives a 400 error. A colleague who works in Python suggests downgrading the SDK, so he searches for an older Rust release and finds none that helps.

The Anthropic Rust SDK has no version from before API version `2026-10-21`, and Claude models numbered 4.6 or lower don't support that version on Bedrock. Pinning an older release is therefore not an option in Rust. The fix is a header: to call these models on the `bedrock-runtime` endpoint, he sets the client's `anthropic-version` header to `bedrock-2023-05-31`.

Installation takes two commands, one for the SDK with its `bedrock` feature and one for `tokio`:

```bash
cargo add anthropic --features bedrock
cargo add tokio --features macros,rt-multi-thread
```